**Calling an endpoint that has no SDK method**

*TypeScript. I need to hit a Claude API path the client has no typed method for. Do I drop down to raw fetch and rebuild retries?*

Keep using the client. The Anthropic TypeScript SDK (`@anthropic-ai/sdk`) is typed for the documented API, but it also exposes HTTP verb methods such as `client.get` and `client.post` for undocumented endpoints. Pass the path, then an object with `body` and `query` as needed:

```typescript
const client = new Anthropic();

await client.post("/some/path", {
  body: { some_prop: "foo" },
  query: { some_query_arg: "bar" }
});
```

The path and field names above are placeholders. Options set on the client, such as retries, are respected on these requests, so there is no retry logic to rewrite.